**I saw a "1.7x" caching factor for Claude Managed Agents. Did Anthropic run the tasks once with caching off and once with it on?**

No. Claude Managed Agents applies prompt caching itself, so the factor compares two prices for one set of requests, not two settings. Anthropic re-priced the recorded token counts from Claude Haiku 5.5's run of 79 test tasks on October 7, 2026.

The first price charges every input token at the uncached input price, with output tokens unchanged. The second prices each session alone, treating each request's prior prompt as a cache read and its new tokens as a 5-minute cache write. Dividing the first by the second gives 1.7: without caching, the run's token cost would have been 1.7 times as high.